During a trial run, Anders, an IT administrator at a shipping museum, added a target record to the organization's Claude setup by mistake. He has its ID and wants a short TypeScript script to take it out again.

The Anthropic TypeScript SDK deletes a target of a Claude Tag bundle with a beta method. A bundle is an organization-level Claude Tag resource that has targets nested under it. The first argument is the ID of the target itself:

```ts
const deleted = await client.beta.organization.claudeTag.bundles.targets.delete(
  targetID,
  { ...params },
);
```

Here `client` is the SDK client and `params` stands for the request parameters. The SDK sends DELETE /v1/organizations/claude_tag/bundles/{bundle_id}/targets/{target_id} and returns a `BetaClaudeTagDeletedBundleTarget`. Anders could not have edited the record through this namespace, because `bundles.targets` offers only `create`, `retrieve`, `list` and `delete`.